Design tokens in the Claude for Manufacturing artifact style (`shared/artifact-style.md`) are CSS custom properties, and every color and font is defined as one. Components never carry a literal hex value. The stated benefit is that a single override point recolors the whole page correctly. The guide's panel component, for example, refers to tokens for its colors:

```css
.panel {
  background: var(--paper-raised);
  border: 1px solid var(--line);
  border-radius: 4px;
  padding: 1.5rem;
}
```